**I'm parsing Managed Agents session objects, and `agent.multiagent` changes shape between sessions. What cases should I handle?**

Handle three. In the session object of the beta Claude API, such as the one `POST /v1/sessions` returns, `agent.multiagent` is null when the agent is single-threaded.

With `type: "coordinator"`, an `agents` array lists full agent definitions that the coordinator may spawn as session threads. It can also contain entries of `type: "advisor"`, each naming a model that the primary thread may consult mid-turn.

With `type: "multiagent_20261001"`, there are three members: `advisor` (whether the primary thread can consult an advisor model), `subagents` (whether the agent can spawn session threads) and `workflows` (whether it can start workflow runs).